A policy manager has been asked to follow how governments and international bodies are approaching artificial intelligence, and he needs a first set of publishers to watch. The Regulatory Source Catalog for the reg-feed-watcher skill, in the regulatory-legal plugin of Anthropic's claude-for-legal repository, suggests a starter pack for an AI governance team. It opens with the Federal Register, filtered to the FTC, HHS, NIST and Commerce, plus NIST Cybersecurity RSS. European and international coverage comes from the EU Commission Press Corner, the EDPB, the OECD AI Observatory and the Council of Europe. IAPP, FPF and Artificial Lawyer supply secondary commentary, to be traced back to primary regulators. The pack closes with the California AG (ADMT) and the CPPA. The catalog calls the OECD observatory best for tracking non-EU, non-US AI rulemaking.